**Q: We manage Claude Code for a large engineering team. Is there a way to stop people from running versions we haven't approved?**

Yes. Claude Code 2.1.163 added two managed settings for this, `requiredMinimumVersion` and `requiredMaximumVersion`. Together they describe the range of Claude Code versions that are allowed, with one setting as the lower bound and the other as the upper bound. When the installed version falls outside that range, Claude Code refuses to start and directs the user to an approved version. The check therefore covers both directions: an installation that is too old is turned away, and so is one that is newer than the maximum you permit.